**Network access in `claude plugin eval`**

`claude plugin eval` (Claude Code v2.1.269 or later) has no network sandbox outside shell commands. Shell commands that you grant to a run follow the sandbox's network rules. A `WebFetch(domain:…)` grant is different: it reaches the named domain directly. The plugin's own hooks and its real MCP servers are not restricted in this way and can reach any host.